The string `"workspace_member_deleted"` in a Claude API response marks a deleted Workspace Member. It does not vary with the user or the workspace involved: every successful removal of a user from a workspace reports this same value as the deleted object type. The value is found in the `type` field of the object that the Delete Workspace Member endpoint returns.